**Q: Which releases matter for permission bypass flags on `claude agents`? I passed `--dangerously-skip-permissions` and never saw a disclaimer.**

Three Claude Code versions are involved. `claude agents`, which opens the research-preview agent view for background sessions, first accepted `--dangerously-skip-permissions` in v2.1.142. Version v2.1.143 then made it accept `--allow-dangerously-skip-permissions`, and the same release added the `worktree.bgIsolation` setting.

The missing disclaimer points to a version before v2.1.196. From v2.1.196, passing `--dangerously-skip-permissions` to `claude agents` showed the bypass disclaimer instead of being silently dropped, so check whether your install predates that release.